`order=asc` reverses a time series from Claude Platform's Usage and Cost Analytics API (beta) so that the oldest bucket comes first; without it, `order_by=time` puts the newest bucket on top. A series also needs `time_bucket_width` set to `1m`, `1h` or `1d`, and setting a width makes `ending_at` mandatory.

```
GET /v1/organizations/analytics/usage?starting_at=<start>&ending_at=<end>&time_bucket_width=1h&order_by=time&order=asc
```

Buckets that hold no data are left out of the response instead of appearing as rows.